A site reliability engineer built a Claude Code mod that plays a short ding after each deploy step. In a cloud session in the Desktop app's Code tab, the ding sounds while she watches the session but goes missing whenever she has switched over to her browser. Sound is on, so it looks random.

It follows a rule. A clip started with `$.audio.play` in that kind of session is skipped if it begins while the window doesn't have focus, or while a permission prompt or a question is waiting. The one exception is a clip that loops, which isn't skipped. Her one-shot ding fired while the browser had focus, so it was dropped.

To hear it, she clicks in the Desktop app window, or responds to the pending prompt or question, and then triggers the clip again.